**Monthly spend cap for Code Review**

The monthly spend cap for Code Review for Claude Code is set under Organization settings > Usage, at https://claude.ai/admin-settings/usage. On that page, configure the limit for the Claude Code Review service. Code Review analyzes GitHub pull requests for Team and Enterprise organizations, and it is billed through usage credits, separately from the plan's included usage.